**Case study: a design studio adds Claude Enterprise next to its API work**

A design studio has one engineering team that builds with the Claude API. It now wants the rest of the staff to use Claude through claude.ai. These two purposes belong to two different kinds of organization. Building with the Claude API happens in a Claude Console organization, and using Claude apps such as claude.ai happens in a Claude Enterprise organization. The admin features available to the studio's IT lead depend on which kind she is working in.

She therefore has two places to go. The engineers' organization is managed in the Claude Console at `platform.claude.com/settings/organization`. The staff's organization is set up and then managed from Organization settings in claude.ai at `claude.ai/admin-settings`.

With Claude Enterprise, a company normally also has a parent organization, a container that holds linked organizations. Either kind can be linked, so a parent may hold Claude Console organizations as well as Claude Enterprise ones. A parent is not a requirement for API work, because a Claude Console organization can also stand alone.

In the studio's arrangement both organizations are linked to the parent. The IT lead sets up single sign-on on the parent for both of them. Certain features work in a similar way: the Compliance API, which reads records for audits, is turned on once for the parent and then applies to every linked organization.

Her last job is staff permissions. Each member of the Claude Enterprise organization has exactly one organization role, such as primary owner, organization owner, or user. Groups, which connect members to custom roles, belong to the parent organization rather than to the Claude Enterprise organization itself.